**How to review your Claude usage credits before deleting or moving an account**

This checklist is for individuals on Claude Pro, Max, or Ultra who hold usage credits, the purchased balance that keeps Claude working at standard API rates after a plan's included limits are reached.

1. **Look up your expiration dates.** They appear on the Usage page in Settings. Anthropic emails you before purchased credits expire, so watch for that message as well. Generally, only credits purchased on or after December 7, 2026 expire, 12 months after purchase, and dates differ in certain jurisdictions.

2. **Note where you bought the credits.** The refunds tied to account moves and closures apply to credits bought directly from Anthropic. Credits can also be bought in the Claude mobile apps where in-app purchases are available.

3. **See whether your change qualifies for a refund.** Directly purchased credits are refunded if you upgrade to Team in place, if your personal account moves to an organization (Bring what you can is one way), if you close it with Start fresh, or if it closes at a domain claim deadline. Credits already spent are never refunded.

4. **Use the balance before a plain deletion.** Deleting your Claude account forfeits every remaining usage credit, and no refund follows. Usage credits apply to both Claude conversations and Claude Code terminal usage, and they are drawn on once one of your plan's included limits is fully used. They work only with an active paid plan, so spend them while your subscription is still active.

5. **Delete the account last**, once the balance is spent or you have accepted losing what remains.